**Detaching first is the wrong start for a bucket move**

Taking the old bucket off a workspace is not a step in changing buckets for Enterprise Frontier Safeguards (EFS), the beta feature on Claude Platform. If you remove the old Amazon S3 bucket before selecting its replacement, the workspace's new Sealed Safety Data can go to Anthropic-managed storage rather than to storage you own. Leave the old bucket selected until the new one is created and connected, then switch the workspace straight to the new bucket under **Sealed Safety Data storage** and save.